Each night a podcast network has Claude tag and describe the day's episode transcripts. Nobody reads the results until morning, yet the job makes ordinary real-time Claude API calls, with a tool loop that looks up show details along the way.

When no one is waiting on the response, the Batch API is the cost lever. If the tool loop is in the way, flatten it into one request by pre-fetching its inputs: the application gathers the show details beforehand and includes them with the transcript.

Two cases rule this out. One is a waiting user, since batch adds latency; an editor clicking a button for an instant description should stay on regular calls. The other is when flattening changes how the model reasons, so compare results on the eval before and after flattening.